**Q: I'm making one GIF as a custom Slack emoji and another to post in a message. I was going to make both 480x480. Does Anthropic's slack-gif-creator skill use one size for both?**

No, it gives two different sizes. The slack-gif-creator skill, in Anthropic's anthropics/skills repository on GitHub, lists 128x128 for emoji GIFs and marks that size as recommended. For message GIFs it lists 480x480. Your message GIF is therefore already at the listed size, and the emoji is the one to shrink to 128x128.

Dimensions are set when you create the skill's `GIFBuilder`, the class that assembles frames into a GIF. The emoji size looks like this:

```python
from core.gif_builder import GIFBuilder

builder = GIFBuilder(width=128, height=128, fps=10)
```